A per-developer gateway credential is issued in the second step of rolling out an LLM gateway for Claude Code, the gateway being a service the organization runs between Claude Code and its model provider. Giving each developer their own credential has two effects. Usage is attributed to that developer, and offboarding the developer means revoking one credential. The provider key is a separate secret that stays server-side on the gateway.